Customer-managed encryption keys, abbreviated CMEK, have three distinct effects on Claude Platform. One group of data, including message content and files, is encrypted with the customer's key. A second group consists of features that are turned off or work differently, such as History and Share in the Claude Console Playground. The third is data that stays encrypted with Anthropic's key, such as cache and audit logs. These groupings describe Claude Platform; Claude Enterprise has a separate description of what CMEK covers.